**Q: Where do I find our Claude parent organization ID? And can we rename the parent?**

Before enrolling in centralized management, which is in beta on Claude Enterprise plans, copy the ID from Organization settings > Organization and access in Claude, or from Settings > Organization in Console.

After enrollment, the ID also appears on the General page of the parent console at admin.claude.com. That page is where parent organization owners and admins change the name of the parent, the organization that represents your company. The name shows up wherever the parent is named, including the organization switcher.